**Too slow, or never connected?**

Prompt checks at a pet-insurance quoting startup fail at peak hours, and the developer can't decide between speeding up the screening code and inspecting the network. Inference hooks, the Claude Enterprise feature that waits on your AI security server's allow or deny verdict, label the two problems differently in **Recent errors**.

If the entries read `DlpWebhookTimeoutError`, the verdict didn't come back within the timeout you configured. These count toward the circuit breaker, which stops enforcement after sustained failures, except in shadow mode, where nothing counts.

If they read `DlpWebhookTransportError`, the connection failed or was lost before a full answer came through. Check whether the hostname resolves, whether it resolves to a private address, whether the connection is refused or reset, and whether the TLS handshake succeeds. Transport errors never count toward the breaker.